**A colleague told me to "prefill" so Claude skips its friendly intro and goes straight to my XML. What does that mean?**

Prefilling means that you write the beginning of the `Assistant` turn yourself, in the format you want, instead of leaving that turn empty. It does two things: it bypasses Claude's friendly preamble, and it enforces your structure. For an XML report, the prefilled `Assistant` turn could be:

```xml
<report>
    <summary>
        <metric name=
```

Check your model before relying on it. Prefilling is not supported on Claude 4.6 and later models or on Claude Mythos Preview, so the behavior described here applies only to models that still accept a prefill. On the unsupported ones, use structured outputs where the model supports that feature, or put format instructions in the system prompt.